Five frames per second is the most that Zoom RTMS video allows when the codec is JPG (code 5) or PNG (code 6). An app that needs a higher rate, up to 30 frames per second, uses H.264 (code 7). These limits come from the RTMS SDK quickstart in the partner-built Zoom plugin in anthropics/knowledge-work-plugins, and they apply to the `fps` value, between 1 and 30, given to `client.setVideoParams` in the `@zoom/rtms` SDK.

```javascript
client.setVideoParams({ contentType: 3, codec: 5, resolution: 2, fps: 5, dataOpt: 3 }); // JPG, max 5 fps
```